**Direct email operations on `ActionContext`**

`ActionContext`, the object handed to every action handler in Anthropic's Email Agent Demo, has seven direct email operations: `archiveEmail`, `starEmail`, `unstarEmail`, `markAsRead`, `markAsUnread`, `addLabel` and `removeLabel`. Each takes an email ID, and the two label methods also take a label name. A separate method, `context.sendEmail`, sends mail with `to`, `subject` and `body`, and optionally `cc`, `bcc` and `replyTo`.

```typescript
await context.starEmail(emailId);
await context.addLabel(emailId, "label-name");

const result = await context.sendEmail({
  to: "recipient@example.com",
  subject: "Email subject",
  body: "Email body content"
});
```